Clients of an interior-design app discuss colors and layout first, then choose a furniture retailer. Each retailer has its own remote catalog server. Today the app ends the chat at that point and opens a new one with the retailer attached.

The Messages API can add a Model Context Protocol (MCP) server partway through a conversation. This is a beta capability of the MCP connector, the feature that calls remote MCP servers without a separate client. It needs the `inline-tools-2026-09-15` beta header in addition to an MCP beta header that supports pinned tool lists, meaning `mcp-client-2026-09-15` or `mcp-client-2026-11-21`.

Both names go in the `anthropic-beta` HTTP header, separated by a comma:

```http
anthropic-beta: mcp-client-2026-11-21,inline-tools-2026-09-15
```

Include only one `mcp-client` name, and one that your platform accepts. Combining `mcp-client-2026-11-21` with another `mcp-client` header returns a 400 error.